**Q: Am I right that the S&P Global earnings preview skill doesn't let Claude start drafting until all the research is finished?**

A: That's right. The `earnings-preview-single` skill, in the partner-built S&P Global plugin of Anthropic's `anthropics/financial-services` repository, organizes its work into numbered phases, and Phases 1-5 cover research and data collection. Its Critical Rule says all five must be complete before any part of the report is written. Claude therefore cannot draft an opening after Phase 1 (Company Profile & Setup) or write up the call after Phase 2 (Earnings Transcript Analysis). It records data in working files during those phases and generates the HTML report later, in Phase 7.